CronCreate is one of the tools through which a Claude Code mod can schedule jobs. If the user interrupts a running turn, for example with Esc, and such a job comes due before the user's next input, the job starts no turn at that moment. What follows depends on the kind of job. A one-time job runs once the user has sent input. A recurring job loses that particular run and keeps its schedule. The mod needs to take no action in either case. This handling requires Claude Code v2.1.304 or later.